Ingrid is a cloud administrator whose manufacturing company uses Claude Platform on AWS. She has AWS credentials in her shell and wants to see which workspaces are on a telemetry destination's list. A snippet that a friend sent uses `api.anthropic.com` and an API key, which isn't her setup.

On Claude Platform on AWS, List Telemetry Destination Workspaces goes to a regional AWS host, and the request is signed with SigV4 through curl's `--aws-sigv4` option:

```bash
curl https://aws-external-anthropic.$AWS_REGION.api.aws/v1/organizations/telemetry_destinations/$DESTINATION_ID/workspaces \
    -H 'anthropic-version: 2026-10-21' \
    --aws-sigv4 "aws:amz:$AWS_REGION:aws-external-anthropic" \
    --user "$AWS_ACCESS_KEY_ID:$AWS_SECRET_ACCESS_KEY" \
    -H "x-amz-security-token: $AWS_SESSION_TOKEN" \
    -H "anthropic-workspace-id: $ANTHROPIC_AWS_WORKSPACE_ID"
```

Her access key pair goes in `--user`, the session token in `x-amz-security-token`, and the workspace ID in `anthropic-workspace-id`. `DESTINATION_ID` is the destination's `tdst_...` ID. The result lists entries newest first, archived workspaces included.